**I've built up a pile of Hookify rules and lost track. How do I see what's active and switch some off?**

The Hookify plugin for Claude has a command for each job. To see the active rules, run:

```
/hookify:list
```

To manage them, run:

```
/hookify:configure
```

The configure command lets you enable or disable rules interactively, so it is the one to use for turning a rule off or back on. Changes in Hookify take effect immediately without restarting Claude. The plugin also ships a `/help` command, described in its marketplace listing as "Get help with the hookify plugin". The listing's inventory of included commands names these three as /list, /configure and /help, alongside /hookify for creating rules.